Every request from a veterinary clinic's scheduling app begins with the same pasted paragraph telling the model to behave like a careful front-desk coordinator. The developer also wants it to look up free slots through the clinic's own code.

Claude Managed Agents holds both on a persistent agent object. In the Python SDK, `client.beta.agents.create` takes the standing instructions as `system`, and a single `tools` list accepts the built-in `agent_toolset_20260401` toolset alongside custom tools.

```python
agent = client.beta.agents.create(
    name="Front Desk",
    model="claude-opus-5-6",
    system="You are a careful front-desk coordinator.",
    tools=[
        {
            "type": "agent_toolset_20260401",
            "default_config": {"permission_policy": {"type": "auto"}},
            "configs": [
                {"name": "web_fetch", "enabled": False},
                {"name": "web_search", "enabled": False},
            ],
        },
        {
            "type": "custom",
            "name": "find_slots",
            "description": "List free appointment slots",
            "input_schema": {
                "type": "object",
                "properties": {"day": {"type": "string", "description": "Day to check"}},
                "required": ["day"],
            },
            "permission_policy": {"type": "auto"},
        },
    ],
)
```

The agent is created once during setup, never in the request path, and its stored ID goes to every later session.